**Blocking a deletion that Claude Code's check might miss**

Claude Code's critical-path check, which examines `rm` and `rmdir` commands targeting directories like your working directory or home directory, can fail to recognize some commands. To block a command regardless of what that check sees, you need a control that matches the command itself. A deny rule does this, stopping a matching command in either case. Keep in mind that a mod you have installed remains able to approve some of those denied calls.